**Does `organization_role` show our custom roles?**

*We set up custom RBAC roles, but the user records only say things like `admin` or `user`. Is the data stale?*

The data is fine, because that field describes something else. On user records in the Claude Compliance API, `organization_role` is the built-in membership level the user holds in the organization you listed. Its value is one of `admin`, `billing`, `claude_code_user`, `developer`, `managed`, `membership_admin`, `owner`, `primary_owner`, or `user`. Custom role-based access control (RBAC) role assignments are a separate axis, returned by the List roles endpoint, and `organization_role` is independent of them. Query List roles when you need the custom ones.